**Q: I've been going through the Flutter material in the Zoom plugin for Claude, and from memory the audio and camera settings for a Video SDK join are just plain key-value maps. Have I got that right?**

Yes. In the plugin's Flutter Video SDK "Session Join Pattern" example (`partner-built/zoom-plugin` in anthropics/knowledge-work-plugins), both groups of settings are Dart maps passed to `JoinSessionConfig`, the object the app builds before calling `joinSession`:

```dart
final joinConfig = JoinSessionConfig(
  sessionName: 'my-session',
  token: '<VIDEO_SDK_JWT>',
  userName: 'Mobile User',
  audioOptions: {'connect': true, 'mute': true},
  videoOptions: {'localVideoOn': true},
);
```

The `audioOptions` map has two keys, `connect` and `mute`, each set to `true`. The `videoOptions` map has a single key, `localVideoOn`, also set to `true`.